Two identifiers should survive the setup phase when a Rust program has to create its own Claude Managed Agents (beta) resources: the environment's ID and the agent's ID. Agents are persistent, so later code references the saved values and does not repeat the creation. This approach applies only when definition files synced with `ant apply` are not an option. Each identifier is read from the `.id` field of a `create` response.

```rust
// params: an AgentCreateParams value built during setup
let agent = client.beta().agents().create(params).await?;
let agent_id = agent.id; // save it, and save environment_id the same way
```